**I run evals for a living, so I want the breakdown: how much of OffDeal's jump from 25% to 85% came from the Claude Agent SDK itself?**

The move from 25% to 60% came from the switch alone, according to Ori Eldarov, CEO of the investment bank OffDeal: "Just switching to the SDK moved our score on that eval from 25% to 60%. That's a massive climb on an eval, just from switching a few lines of code." Later improvements to MCP design and prompting pushed the score to 85%. The eval is OffDeal's internal benchmark for its agent Archie. Eldarov noted that the 60% represents a composite score across complex qualitative and quantitative rubrics, not a simple pass/fail rate.